Prompt caching in Claude Managed Agents is applied by the service, so Anthropic's caching factor for Claude Haiku 5.5 compares two prices for identical requests. The numerator charges every input token at the input price, with output tokens unchanged. The denominator prices each session alone, treating each request's prior prompt as a cache read and its new tokens as a 5-minute cache write. For the October 7, 2026 run the ratio was 1.7, and a second run on October 8, 2026 gave 1.7 as well.